An accounting firm's bookkeeping agent has its secrets spread across a shared password spreadsheet. One is an OAuth login for an MCP (Model Context Protocol) server, one is a fixed bearer token for a second MCP server, and one is an API key that a payments SDK reads. The developer wants one proper home for all three.

In Claude Managed Agents (beta), that home is Vaults, the feature for storing credentials. Vaults cover MCP authentication as well as API keys used by CLIs or SDKs. Every credential has one of three types: `mcp_oauth`, `static_bearer` or `environment_variable`. Here the OAuth login maps to `mcp_oauth`, the fixed token to `static_bearer`, and the SDK's key to `environment_variable`.

Calls on `client.beta.vaults.*` need the `managed-agents-2026-04-01` beta header, which the SDK adds automatically.